A property manager is about to paste in months of maintenance logs, tenant notes and contractor quotes, and somewhere in that pile he has to say which building he cares about and what his budget ceiling is. Where should those two points go?

For long contexts, meaning prompts that carry a great deal of material, Anthropic's guide "Best practices for prompt engineering for 2026" gives a two-part strategy: structure the information clearly, and put the most critical details at the beginning or end. The advice appears alongside the guide's account of "lost-in-the-middle" issues, where models historically struggled to attend equally to all parts of long contexts, which it says improved context awareness in Claude 4.x helps address.

He can open or close with the building and budget, then separate the logs, notes and quotes. For most use cases, the guide considers clear headings, whitespace and explicit language sufficient structure.